**I'm connecting our GitHub organization to Claude Tag, and where I expected "Link" there's an "Authorize SSO" button. If I click it, is the organization linked?**

Clicking it doesn't complete the link, because linking is a second step. On **Organization settings > Git providers**, an **Authorize SSO** button in place of **Link** means your GitHub token isn't authorized for that organization's single sign-on (SSO). The button opens github.com, where you authorize the token. After you return to the Git providers page, you link the organization. An account that's linked to your Claude organization shows **Connected** in the table's **Status** column, so check for that afterward.